Sometimes a failed request is preferable to a quietly shrunken image. The Claude API already behaves this way for one category: screenshots and zoom images handed back to the computer use or browser use toolsets inside `tool_result` content get a validation error when they exceed the model's resolution limits, so resizing them beforehand is the application's job. Every other image that is too large would normally be scaled down. To turn that downscaling into an error, set the `transformations` field on the image block.